**Q: Where do Drawings in Claude Desktop get their libraries, maps, and fonts? I need to know what to unblock.**

In Claude Desktop 20.3155.0 or later on third-party (3P), Drawings load these resources from six hosts: `cdnjs.cloudflare.com`, `cdn.jsdelivr.net`, `unpkg.com`, `esm.sh`, `fonts.googleapis.com`, and `fonts.gstatic.com`.

Two network boundaries are involved. Drawings load from these sites where `allowedEgressHosts`, the agent egress allowlist, allows them. Your perimeter firewall is a separate control and must allow the same hosts, since a host permitted by `allowedEgressHosts` isn't reachable if the corporate network blocks it.